**Q: We're shipping a cleanup that moves a chunk of text out of our system prompt. It's a deploy, not a mid-chat edit, so live Claude API conversations are fine?**

They are affected. For a conversation already in flight when you deploy, moving content out of `system` or `tools` is an edit like any other. Have your harness (the code that assembles requests) keep sending the stored `system` and `tools` bytes to existing conversations, and send the new bytes only to new ones.

If it cannot, in-flight conversations take one cold prompt cache miss. Where the preserved-thinking check is enforced, which ties thinking blocks to the conversation that produced them, those conversations are also rejected until their thinking blocks are dropped.